Custom resource paths and screen-share style setups on iOS are the cases that the Zoom plugin's iOS setup notes connect to a small group of initialization options in the Zoom Meeting SDK React Native wrapper. The plugin is a partner-built Claude plugin in anthropics/knowledge-work-plugins. Its notes, drawing on the wrapper package's sample project, name three init fields for these situations, and all three are optional:

```
bundleResPath
appGroupId
replaykitBundleIdentifier
```